**Q: Who wrote Anthropic's follow-up piece on getting started with an AI-native development lifecycle, and what does it cover?**

The article is "The path to an AI-native SDLC: where and how to start," published by Anthropic on Claude.com on December 17, 2026. Its authors are Louis Claxton, Reshmi Krishna and Bernard Park. SDLC stands for software development lifecycle. The article first sets out the prerequisites a team should meet, then describes three steps for getting started. Step 1 is to agree on targets, Step 2 is to find the biggest bottleneck, and Step 3 is to fix that bottleneck with one team.